A nightly job that asks Claude for fresh news on thousands of companies can be sent as a batch with the web search tool included. The team running it should expect each search to cost what it costs in an ordinary Messages API request. They should also leave slack in the schedule, since a large job with many searches might finish later: search requests are throttled per organization so that shared capacity is protected. The product applying this throttling is the Message Batches API.